`upstream.tls.include_system_cas` and `upstream.tls.ca_file` are the two `mcp-proxy` settings that govern trust for `https://` routes in the Claude Enterprise MCP tunnel stack. The first defaults to `false`, and setting it to `true` makes the proxy trust public certificate authorities (CAs) and any CA that you added to the image. The second has no default and gives the path of a CA bundle, which you mount in the proxy's container. Every `https://` route needs one of them.